An entry in the Claude changelog dated October 7, 2026, carried Anthropic's announcement that three Claude subscription plans now come with monthly API credits. The plans named were Max, Ultra, and Team, and the credits are for use on the Claude Platform. The entry ran under the headline "Monthly API credits now come with Max, Ultra, and Team plans."